Priya is a budget analyst who spends half her week with the finance office and half with the parks program. The two groups have separate Claude workspaces at her agency, and she asks the administrator to put her in both so she can switch depending on the day.

Claude for Government does not allow this. Those workspaces are organizations, each holding a set of users, a set of seats, its own spend caps and its own product settings, and a user never belongs to more than one organization at a time. The tenant administrator has to decide whether Priya sits in finance or in parks. That placement is set with the routing rules on the Identity and access page. If her work later shifts toward the other group, a routing rule can move her from one organization to the other.